**Availability of automatic caching**

Automatic caching, the prompt caching mode for Claude that is enabled by a top-level `cache_control` field, is not available on every model or platform. Where it is missing, the top-level field is rejected. Requests there have to rely on explicit `cache_control` markers alone, each placed on a content block. Availability should be checked for the specific model and platform before the top-level field is used.

```json
"system": [
  {"type": "text", "text": "<large shared prompt>", "cache_control": {"type": "ephemeral"}}
]
```